Remote MCP servers reachable through the Anthropic MCP connector API come from several companies, which have deployed them to provide remote access to services and tools through the MCP protocol. Anthropic shows some as examples for Claude API developers. Those examples are third-party services: they are designed to work with the Claude API, but Anthropic does not endorse, own or operate them. Users should review a server's security practices and terms and connect only if they trust it.